**When did the MCP Governance Working Group's charter become official? I had assumed it was approved the day it was written.**

Approval came about five months after the first version. The Changelog of the Model Context Protocol Governance Working Group charter records the initial charter on 2026-05-06. On 2026-10-08 the charter was aligned with the WG/IG (Working Group and Interest Group) model from 2026-09. Core Maintainers approved it three days later, on 2026-10-11. The approval date matters beyond the record, because the horizons of the group's success criteria run from it, and so does the interim Lead's term of no more than one year.